**Q: A colleague told me the word "CER" isn't supposed to show up as a label on the student science worksheets from the k12-lesson-differentiation skill. True?**

Your colleague is correct. Anthropic's `k12-lesson-differentiation` skill tells Claude never to label anything "CER" or "sensemaking" on the printed science worksheets, because those are teacher terms. CER is shorthand for Claim, Evidence, Reasoning, and on the student page the organizer labels spell that out as "Claim / Evidence / Reasoning". The sensemaking frame gets a student-friendly introduction as well: it appears under the words "Check your thinking". The rule applies to the printed worksheet page, and the skill's science reference file points to the Student-facing language guidance in `references/output.md`.